Mei runs a Model Context Protocol (MCP) server that composes warehouse instructions fresh on each request, so she cannot publish a stable checksum for them. Her workaround is to omit the file list altogether.

The MCP Skills Extension (SEP-2640, a Final-status proposal created 2026-04-23) has an explicit marker for this. When a skill (agent instructions centred on a `SKILL.md`) is generated dynamically, so that stable digests cannot be published, the server MUST put this in the skill's entry instead of an array of files:

```json
"resources": "dynamic"
```

The marker lets a host application tell a deliberately unverifiable skill from a malformed entry. Mei's version with no `resources` is invalid, and hosts MUST NOT load it.

There is a cost. A `"dynamic"` skill offers no content integrity and cannot be content-bound, meaning approval cannot be tied to verified files. Hosts MAY decline to load it, and Mei SHOULD expect that some will.